**Choosing an Inspector client for a CI pipeline**

For checking an MCP server inside a headless CI job, the right MCP Inspector client is the CLI. The keyboard-driven terminal client is a poor fit there, because it depends on a genuine TTY with raw-mode support and does nothing useful in such a job. That interactive client, the MCP Inspector TUI (`mcp-inspector --tui`), is meant for a person at a terminal, for example on a remote host reached over SSH.